**Can a mod extend the Claude Code mods API? Any sample?**

*Want to add my own namespace. Need code to copy from.*

A mod can add a namespace to the mods API, the interface a mod's hooks (its event handlers) call to do anything outside their own code, such as draw, read a file, or make a network request. The model to follow is the built-in `telemetry` mod, public in the `mods` directory of the anthropics/claude-code repository: https://github.com/anthropics/claude-code/tree/main/mods/telemetry. You get a complete plugin there, with its hooks module and tests.

For context while reading, this mod appears in `/plugin` as `cc-plugin-telemetry`. It sends the analytics records that some mods log, such as built-in ones, wherever Claude Code's own analytics are on.